**Q: My understanding is that with the Rocket Lawyer plugin, Claude can look over a contract first and a human attorney can weigh in afterward. Correct?**

Yes, that matches Rocket Lawyer's listing in the Claude marketplace. You can upload a contract and ask Claude to flag anything in it that looks risky. Should you then want a second opinion from an attorney, the listing says Claude "can escalate straight to that same attorney," meaning the Rocket Lawyer attorney in your jurisdiction that you are matched with when you describe a legal question or situation to Claude. The escalation is conditional on your wanting that second opinion. The plugin requires a Rocket Lawyer account, which is free to start.